**An automatic seat charge after someone joins a Claude organization**

A self-serve Claude Team or Enterprise organization can be charged for a new seat simply because a teammate joined by link when none were free. That purchase is automatic. It doesn't occur on plans bought through AWS Marketplace or on sales-assisted plans, where the request is held for admin review instead. Link joiners receive the lowest seat tier that is available. These are the seat assignment rules of Claude's invite link.